Reusing the name of an existing matter, whether open or archived, leads to a request for a different name when creating a workspace in Anthropic's privacy-legal plugin from the claude-for-legal repository. Before any intake begins, both `matters/<slug>/` and `matters/_archived/<slug>/` are checked for the proposed identifier. That identifier, written in lowercase with hyphens like `zenith-renewal`, is called a slug, and the check is step one of `/privacy-legal:matter-workspace new <slug>` in the matter-workspace skill.